# Letter to a new teammate: how we feed images to Claude Sonnet 5.5

Welcome to the document-extraction group. Two kinds of image will give you the most trouble: crowded charts from financial reports and technical drawings from equipment manuals. Here is how we set up Claude Sonnet 5.5 for both.

Never send one of these images without a tool for inspecting it. When the model can crop the image, zoom in, or run code on it, it reads dense charts and technical drawings markedly more accurately. You don't have to design the tool from nothing, because the crop tool recipe at https://platform.claude.com/cookbook/multimodal-crop-tool contains a working definition.

Next, choose the effort level, the setting that governs how much the model thinks and therefore affects quality, latency and cost. The right choice differs between our two queues.

For the chart queue, the tools improve results at every effort level. Your first instinct after a misread axis may be to turn effort up, but adding tools does more. In testing, Claude Sonnet 5.5 with tools at `high` effort read charts more accurately than it did with no tools at `max` effort, and the `high` runs cost a fraction as much.

The drawings queue has a threshold. There the tools help only from `high` effort upward, and the gain is largest at `xhigh` and `max`. A crop tool attached to a drawing job at `low` or `medium` effort shouldn't be expected to improve anything.

So when a chart answer misses detail, check first whether the tools were declared. When a drawing answer misses detail, check the tools and also confirm that effort is at least `high`.